**`items.sources.instructions` and the members of its entries**

`items.sources.instructions`, in the Anthropic Terraform provider's `anthropic_beta_claude_tag_slack_channels` data source, is a list of the settings levels that contribute text to a Slack channel's `instructions`. The list runs broadest first, in the order the text is joined, and is empty when no level contributes. Every entry has six read-only members: `default`, `slack_channel`, `slack_default`, `slack_grid_channel`, `slack_parent_channel` and `slack_workspace`. These are the same six that `items.sources.guest_policy` has.

```hcl
data "anthropic_beta_claude_tag_slack_channels" "example" {
  slack_workspace_id = "T0123ABCD"
  include_inherited  = true
}

output "instruction_sources" {
  value = data.anthropic_beta_claude_tag_slack_channels.example.items[0].sources.instructions
}
```